**Message threads with Resumable Messages: what to store**

A message thread on the Claude API stores a turn's complete blocks on the server. When the request also enables Resumable Messages (beta, header `resumption-2026-10-08`), you keep the resumption token, although a response on a thread might not get one. The thread's server storage expires long before the token does, so keep the conversation and the complete blocks too. If a turn ends with no complete block and you don't resume it, your copy of the conversation keeps its `assistant` message with empty `content`.